**Q: I spend a lot of time answering questions in the MCP Discord and reproducing other people's bug reports. I've always assumed none of that "counts". Am I right?**

No, both activities are recognized. SEP-2148 (MCP Contributor Ladder, created 2026-01-15) lists the pathways to advancement in the Model Context Protocol project, and your work falls under two of them.

**Community building** covers onboarding new contributors, facilitating working groups, supporting the community on Discord and GitHub discussions, and organizing events or representing the project at them.

**Quality and security** covers bug triage and reproduction, security review and analysis, improving test coverage, and release validation.

Your Discord answers are community support, and your reproductions belong to the quality and security pathway.